A change to an agent's setup sets off another round of evaluation in an AI-native software development lifecycle (SDLC). Each time the setup is altered, the evals (evaluations) run again. Leads whose organization already uses Claude Code can learn to explain this practice in the Claude Academy course named "The AI-native SDLC playbook".